**How deep a codebase search goes in Claude Code**

A targeted lookup and a comprehensive analysis of a codebase call for different amounts of searching, and Claude Code distinguishes them. Claude asks for quick when it needs a targeted lookup, very thorough when it needs comprehensive analysis, and medium for balanced exploration. These three values are the thoroughness levels that Claude specifies when invoking Explore, the built-in subagent for file discovery and code search.